A data scientist named Kofi has his policy text and two JSON schemas loaded in a notebook: one for fields extracted from content, one for placement context. He wants a single call that produces the rules and shows whether they needed correcting.

In the Claude Cookbook guide "Content policy enforcement with Claude", that call is `compile_policies` from the guide's Python file `pipeline.py`. It makes real API calls, so `ANTHROPIC_API_KEY` must be in the environment or a `.env` file.

```python
compiled, attempts = compile_policies(policies, schema, context_schema)
for a in attempts:
    status = "clean" if not a["problems"] else json.dumps(a["problems"])
    print(f"round {a['round']}: {status}")
```

`compiled` holds `rules`, `derived_fields` (yes/no fields the model judges during extraction) and `uncompilable` (clauses that map to no field and no judgment). Each entry in `attempts` records its `round` and the `problems` the validator found, so Kofi can see what was sent back to Claude for repair.